**Why a sent schema can differ from the one you defined**

A developer who compares their JSON schema with the version sent to Claude may find `maxLength` or `minimum` missing, extra text in field descriptions, `additionalProperties: false` on all objects, and unsupported string formats gone. These differences come from the schema transformation that most Claude SDK helpers perform for structured outputs. The dropped constraints, which can also include `maximum` and `minLength`, are the extra description text: the helper moves them there. Java developers won't see this rewriting, because that SDK doesn't transform schemas.